Streaming with `converse_stream` is the better choice than waiting for the whole reply when building a chat interface on Claude with Amazon Bedrock. The function returns pieces of text as they are generated, so the person using the app can read the answer while it is still being written. That turns the interaction from "submit and wait" into "submit and watch the response appear," and the application comes across as more responsive and engaging as a result.